# Three things an account manager shouldn't say about a customer-held EFS bucket

Account managers at companies that build on Claude Platform field questions from customers who keep their own bucket under Enterprise Frontier Safeguards (EFS). Each reassurance below sounds reasonable and is wrong.

**"The request went through, so your bucket and key were used."** Acceptance doesn't show that. A workspace that isn't linked to the customer takes the same request and applies its own key, its own bucket, and its own retention settings. A more accurate reply: "We send your requests through the workspace linked to you, with your user profile ID on each one, and you can check your bucket for new objects."

**"A former customer's workspace is idle, so we can put you on it today."** A workspace becomes linked when its customer is set at creation, which in the Admin API means setting `user_profile_id`. Nobody can change or remove that customer afterward. If a second customer used the workspace and its user profile, their safety data would go to the first customer's bucket and key. A more accurate reply: "We never reuse a workspace or a user profile, so we'll set up a new workspace linked to your own profile."

**"If you run out of time on a Safety Case, tell us afterward."** The response period for a Safety Case is 7 days, and a customer who needs extra time has to tell the platform company while that period is still open. The company also can't respond for the customer. A more accurate reply: "Contact us before the 7 days end if you need longer, and send your answer as a response file."